After downloading a workbook that Claude built, you may want to extend it while staying inside the spreadsheet. Suppose the workbook evaluates hiring criteria and you want an added tab flagging interview signals that duplicate one another, so that the ones adding no new information can be cut. The tool for this reads the data, changes formulas and adds to the existing workbook from an Excel sidebar. It is Claude in Excel.